The tool dispatcher in a music-mastering app logs "no handler for wait". Its developer had added the `wait_20261101` entry to `tools` and assumed that Anthropic's servers would do the pausing while a track is processed.

With async tools on the Claude Messages API, the waiting happens in the application. The wait tool lets the model, here `claude-opus-5-6`, pause when it has nothing else to do or say until a result arrives, and Claude calls it like any tool that the application runs. The response has a `stop_reason` of `tool_use` and a block like this:

```json
{ "type": "tool_use", "id": "toolu_02", "name": "wait", "input": { "timeout_seconds": 120 } }
```

`timeout_seconds` is optional, so the handler must cope with its absence. Claude sets it to limit this one wait, and the API doesn't act on it. The dispatcher needs a `wait` handler that applies the limit and answers the call with a `tool_result`.